Only problems solved correctly in all runs by the delegated setup were counted in one of Anthropic's results for Claude multimodel designs. That selection means the result does not cover problems the setup sometimes got wrong. A team whose routine jobs have a long cost tail should test both accuracy and spend before relying on it. The finding in question supports the orchestrator strategy and comes from an easy BrowseComp slice run on earlier Claude models.